**`coworkEDRIntegration` and `coworkEDRIntegrationVendor`**

These two keys set up an approved vendor's endpoint detection and response (EDR) sensor inside the Claude Desktop virtual machine on Claude for Government, a beta capability on Claude Desktop 6.6395.1 or later for macOS and Windows.

- `coworkEDRIntegration`: the path of the vendor's package on the device
- `coworkEDRIntegrationVendor`: the vendor's ID

An administrator adds both beside `bootstrapUrl` in the computer-level macOS profile or machine-wide Windows policy. The sensor can then send prompts, files, and Claude's responses to that vendor, and Allowed network hosts doesn't limit its traffic.